The `memo` skill in Anthropic's legal-clinic plugin (anthropics/claude-for-legal) requires a disclosure in every output, whichever pedagogy posture the supervisor's guide has set. The line names the active mode and then describes what the student did versus what the skill did. Its template reads:

```
**Pedagogy mode: [assist/guide/teach]** — set by your supervisor's guide. This means I [description of what the student did vs what the skill did].
```